A vineyard cooperative lets staff ask Claude about cellar inventory, and the connection runs on two servers in different towns. One site is closing. The manager worries that everyone will lose the connector they already set up.

They won't have to. A Claude Enterprise MCP tunnel can run on several clusters or hosts, each with its own install of the tunnel stack, and one of those installs can be removed while the tunnel and its connectors stay in place. The cooperative follows the procedure for removing one cluster or host, and the other server keeps serving.

The rule changes when only one install is left. If the cooperative later retires its final server too, the single-install procedure no longer applies, and the right action is to remove the tunnel itself.